An admin checking when an organization's Claude API keys run out can read the `expires_at` field that List API Keys returns in the Admin API. The value reflects a choice added to the Claude Console on July 8, 2026, made when an API key or Admin API key is created: **Never**, a custom duration, or a preset. Creators get an advance email from Anthropic for lifetimes of 7 days or more, and existing keys didn't change. The feature is key expiration.